# Customer and Agent Roles in Zoom Cobrowse Compared

Zoom Cobrowse divides a session between two participants, each identified by a `role_type` value. The cobrowse-sdk skill in the partner-built Zoom plugin, part of Anthropic's knowledge-work-plugins repository on GitHub, describes this arrangement in a guide called "Two Roles Pattern." A value of `role_type=1` marks the customer session, and `role_type=2` marks the agent session.

| | Customer | Agent |
|---|---|---|
| Role value | `role_type=1` | `role_type=2` |
| What the token is for | The customer browser SDK uses it to start or share the session | It loads the agent desk iframe or a custom agent UI |
| Stated precondition | Usually follows the server-side session record | Created after PIN validation |

The two tokens differ in who consumes them and when they come into being. On the customer side, the token goes to the SDK running in the browser, which needs it to begin or share the session. The agent's token does not exist until a PIN has been validated, and once issued it opens one of two interfaces: the agent desk in an iframe, or an agent UI built for the purpose.

What the roles share is how their credentials are handled. The guide advises giving each role its own JWT (JSON Web Token) instead of one token for both, and it advises generating those tokens on the server. A customer page and an agent page therefore each receive a different token from the backend, and neither creates one itself.